# Worked example: matching settlements net to net

The month-end-prep skill in Anthropic's small-business plugin matches payment processor settlements against bank deposits in the ledger. The amounts below are made up for illustration.

Suppose a Stripe report shows a gross sale of 200.00 and a fee of 6.00, and the ledger shows a deposit of 194.00. Comparing 200.00 with 194.00 produces a gap of 6.00, exactly the fee. The ledger records the net bank deposit while the processor's report shows the gross sale, so a direct comparison makes every row look broken in this way. The skill's rule is to use the processor's net payout, gross minus fees. Here that is 194.00, which agrees with the ledger.

With net payouts in hand, five settlement situations are possible:

| Net payout | Ledger deposit | Outcome under the skill |
|---|---|---|
| 194.00 | 194.00, dated one day later | Marked as reconciled, since amount and date agree within 2 days |
| 310.20 | 310.00 | Difference of 0.20 is under 0.50, so it is noted as rounding or a fee and not flagged |
| 450.00 | 449.50 | Difference of 0.50 meets the threshold, so it is flagged with the delta amount |
| 88.00 | None | Flagged "missing in the ledger" |
| None | 125.00 | Flagged "deposit not in processor data" |

The third row marks the boundary. A difference of exactly 0.50 is flagged, because the rule covers 0.50 or more.

The last two rows are mirror cases. One label applies when the processor reports a settlement that the books never recorded as a deposit, and the other applies when the books hold a deposit with no settlement behind it.

No currency symbol appears in the table because the skill's thresholds are expressed in the business's own currency.